A regulatory affairs associate at a small biotech is drafting a Phase 2 drug protocol and has reached the part that tells sites what the vials and the comparator will look like when they arrive. She wonders how much to write and where to find it.

Section 6.2.2, "Formulation, Appearance, Packaging, and Labeling," answers her. It belongs to the NIH-FDA protocol template for Phase 2 and 3 IND/IDE trials, which ships as an asset of the clinical-trial-protocol skill in Anthropic's anthropics/healthcare GitHub repository. She should describe the formulation, appearance, packaging and labeling of both the study intervention and the control product, as supplied, and give the name of the manufacturer of each. According to the template, this information can usually be obtained from the Investigator's Brochure (IB), the package insert or device labeling.